**Which key do I need to edit Claude's Slack channel settings?**

*Q: Which credential for looking up and updating Slack channels with the Claude Tag API? Python SDK.*

A: Use an Enterprise Admin API key. The Claude Tag API is a beta for Claude Enterprise organizations only, and requests that find channels or change their settings need that key. Put it in the `ANTHROPIC_API_KEY` environment variable, then create the client without arguments:

```python
import anthropic

client = anthropic.Anthropic()

page = client.beta.organization.claude_tag.slack_channels.list(
    slack_workspace_id="T01ABCD2EFG",
    slack_channel_id="C05HJKL6MNP",
)
```

Check what `ANTHROPIC_API_KEY` already holds in your environment. For these calls, the value has to be the Enterprise Admin API key.